Valuing a public company is one listed use for a comparable company analysis built with Claude's Model Builder plugin. Such an analysis brings together operating metrics, valuation multiples and statistical benchmarking, and it is produced in Excel/spreadsheet format. The skill responsible is `comps-analysis`, and "institutional-grade" is the term that Model Builder's Claude marketplace listing uses for its output.